`https://platform.claude.com/docs/en/release-notes/system-prompts/claude-sonnet-5` is the address of the system prompt entry for Claude Sonnet 5. As its path shows, the entry sits among the Claude Platform release notes. It publishes the system prompt, meaning the standing instructions given to the model, that Claude Sonnet 5 uses on claude.ai and in the Claude apps. The model concerned was released on June 30, 2026, has the Claude API model ID `claude-sonnet-5`, and is now a legacy model, with Claude Sonnet 5.6 as the current Sonnet model.